A freelance consultant handles both organic search and paid ads for a regional furniture retailer. He wants Claude's help across the whole job of researching search terms, using tools that read information and change nothing.

Automations.app's Keyword Research Skills plugin, in the Claude marketplace, is described by its listing as 12 read-only keyword research skills for SEO (search engine optimization) and PPC (pay-per-click advertising), so both sides of his work are in scope. The listing names seven kinds of work: discovering keywords, analyzing search intent and SERPs (search engine results pages), clustering topics, finding content gaps, assessing difficulty, prioritizing, and reviewing negatives. The "read-only" description is what meets his condition about changes. Among the named skills are `keyword-discovery`, `keyword-clustering` and `keyword-difficulty`.